A volunteer soccer coach wants his assistant to take part in the team parents' group chat, yet nothing posted there ever reaches it.

Group chats are off by default in the iMessage channel plugin for Claude Code. Each one is opted in individually, keyed on its chat GUID, an identifier that looks like `iMessage;+;chat123456789012345678`. The coach enables the group with `group add`, and he can disable it with `group rm` when the season ends:

```
/imessage:access group add "iMessage;+;chat123456789012345678"
/imessage:access group rm "iMessage;+;chat123456789012345678"
```

The quotation marks are required, because the semicolons in the GUID are shell metacharacters. One step comes first: under the default `requireMention: true`, only a `mentionPatterns` regex match triggers the assistant, so he should set at least one pattern before opting the group in.